Square brackets appear in the names of many Datadog API query parameters; `filter[query]` and `page[size]` are typical. A request that uses them must either percent-encode them or run curl with the `-g` flag, as `curl -g`. Within Anthropic's claude-tag-plugins repository, the datadog-api skill covers this case through its `ddog` helper, whose `-g` takes care of bracketed parameters.